Noor clones an unfamiliar open-source repository and plans to run Claude Code on it from a script. Its config includes a command that generates request headers for a tool server. She asks whether that command can run before she approves the folder, and whether it sees her credentials.

Claude Code 2.1.238 set rules for both. An MCP `headersHelper` in a project `.mcp.json` requires that folder's trust dialog to have been accepted. The same holds for inline MCP servers in project or `--add-dir` agent files, and it applies also under `claude -p`, the non-interactive mode.

An MCP `headersHelper` from a project `.mcp.json`, a plugin or an agent file runs without inherited credential environment variables. User, managed and claude.ai-scope helpers run from the Claude config directory. Noor's script will not run the repository's helper until she has accepted the trust dialog.